**Q: Our sync job got a 400 with `too_many_connectors` while listing connectors, with no filters set. I assume that's throttling, so I wrapped it in exponential backoff. Is that right?**

No, retrying will not help, so the backoff loop achieves nothing. On the Claude API's List Connectors endpoint (`GET /v1/organizations/connectors`), `too_many_connectors` with HTTP 400 means that the organization has more connectors than the endpoint can list. Connectors are the remote MCP servers that the organization has added for its members. Have the job check `error.details.error_code` in the response body and stop when it sees this value.

The same code has a second cause that applies only when the `enabled` filter is used: too many connector tool restrictions to filter by. The Connectors API is in beta and is available only to Claude Enterprise organizations without HIPAA readiness enabled.